`wasn’t run on your computer` is a phrase that can appear inside a message in a Claude Code Remote Control session. The plural form is `weren’t run on your computer`. Neither phrase has a separate recovery procedure to look up, because the message that contains it also states the fix. Read the whole message and follow the fix that it gives.